A region and a project are the two values set in code when this example client is built for Claude Models on Google Cloud (Google managed) with the beta Anthropic Rust SDK:

```rust
use anthropic::platforms::vertex;

let client = vertex::ClientBuilder::from_env()
    .region("global")
    .project("my-project")
    .build()?;
```

The region is `"global"` and the project is `"my-project"`. The builder comes from the platform's module under `anthropic::platforms`, so it is written `vertex::ClientBuilder`. To import that module, first turn on the Cargo feature of the same name, `vertex`.